**Worked Example: Describing a Skill So That Users Try It**

Anthropic's "The Complete Guide to Building Skills for Claude" holds that the way a skill is described, in its README, documentation or marketing, determines whether users understand its value and actually try it. The guide illustrates this with a skill for a service called ProjectHub.

**The version the guide marks as bad:**

"The ProjectHub skill is a folder containing YAML frontmatter and Markdown instructions that calls our MCP server tools."

This sentence lists what the skill is made of. It describes features.

**The version the guide marks as good:**

"The ProjectHub skill enables teams to set up complete project workspaces in seconds — including pages, databases, and templates — instead of spending 30 minutes on manual setup."

Here the reader learns what teams accomplish and how much time they save, which follows the guide's principle "Focus on outcomes, not features."

**Adding the MCP + skills story**

A second principle applies to the pairing of a skill with an MCP server, the component that gives Claude access to a service. The guide's sample pitch assigns each part a role:

"Our MCP server gives Claude access to your Linear projects. Our skills teach Claude your team's sprint planning workflow. Together, they enable AI-powered project management."

Anthropic's argument for the pairing is that skills make an MCP integration more complete. When users compare connectors, those with skills offer a faster path to value, which gives them an edge over MCP-only alternatives.

**Where the explanation belongs**

Once the skill is hosted on GitHub, the guide recommends a section in the MCP documentation that explains why using both together is valuable, links to the skill and provides a quick-start guide.